Someone sharing a Claude Code link may not know whether the recipient has the Claude mobile app on their iOS or Android device. One kind of link covers both cases: the operating system hands it to the app when the app is present, and the browser takes it otherwise. It leads to the same Code routes as the `claude://` links, for accounts with access to Claude Code. These are the universal links under `https://claude.ai/code/...`.